# How the services of a Claude Enterprise MCP tunnel start and stop

In the reference Docker Compose deployment of a Claude Enterprise MCP tunnel, `mcp-proxy` and `tunnel-client` both carry `restart: unless-stopped`. A third service, `setup`, belongs to the `setup` profile. All three run as `65532:65532` with `read_only: true`, `no-new-privileges:true`, `cap_drop` set to `ALL`, and logging options of `max-size: "10m"` and `max-file: "3"`.

## What each service is given

The proxy starts with `-config=/etc/mcp-gateway/config.yaml` and `-tunnel-domain=${TUNNEL_DOMAIN:?}`. It sees exactly three host files, all read-only: `./config/mcp-proxy.yaml`, `./data/tls.crt` and `./data/tls.key`. The list is that short because the certificate authority key and the connect token must stay unreadable to the proxy.

The client runs `connect --config=/etc/tunnel-client/config.yaml` and receives `TUNNEL_ID` as an environment variable. Its two read-only mounts are `./config/tunnel-client.yaml` and `./data/connect-token`, the file for the token with which it connects to the tunnel.

## Ordering

The client declares a dependency on the proxy:

```yaml
    depends_on:
      mcp-proxy: {condition: service_started, restart: true}
```

With this entry, Compose shuts the client down ahead of the proxy, and it restarts the client along with the proxy.

## Grace periods

Each service's `stop_grace_period` exceeds a timeout in that service's own config file.

| Service | Config setting | Reference value | `stop_grace_period` |
| --- | --- | --- | --- |
| `mcp-proxy` | `shutdown_timeout` in `config/mcp-proxy.yaml` | 30s | 35s |
| `tunnel-client` | `drain_timeout` in `config/tunnel-client.yaml` | 60s | 70s |

An edit to either timeout should be checked against the grace period in the same row, so that the Compose value remains the longer of the two.